**`allowedOrganizationUuids` in Claude Desktop on 3P**

`allowedOrganizationUuids` is an import allowlist for organizations migrating from Claude Enterprise to Claude Desktop on 3P, the desktop app configured to run inference through a third-party cloud provider or the organization's own LLM gateway. Once it is set, users can bring in history only by signing in, and only from an organization on the list. Personal accounts are refused. Import from a file is turned off, and so is import from earlier sessions on the computer. The setting takes effect on Claude Desktop 2.26454.0 or later; older releases ignore it. Admins should decide whether people who used personal accounts for work should bring that history in.